# Reading the response from Update a Credential

The Claude API's Update a Credential endpoint, `POST /v1/vaults/{vault_id}/credentials/{credential_id}`, changes a credential stored in a vault. It is a beta endpoint, called with the header `anthropic-beta: managed-agents-2026-04-01`. When the update succeeds, the status is HTTP 200 and the body is the updated credential object. This example answers a request that set `display_name` and `metadata` on a static bearer credential:

```json
{
  "id": "vcrd_011CZkZEMt8gZan2iYPQfSkw",
  "archived_at": null,
  "auth": {
    "mcp_server_url": "https://example-server.modelcontextprotocol.io/sse",
    "type": "static_bearer"
  },
  "created_at": "2026-03-15T10:00:00Z",
  "metadata": {
    "environment": "production"
  },
  "type": "vault_credential",
  "updated_at": "2026-03-15T10:00:00Z",
  "vault_id": "vlt_011CZkZDLs7fYzm1hXNPeRjv",
  "display_name": "Example credential"
}
```

Nine top-level fields appear, and they fall into four groups.

**Identity.** The `type` of the object is `vault_credential`. Two identifiers go with it: `id` names the credential and begins here with `vcrd_`, while `vault_id` names the containing vault and begins with `vlt_`.

**Authentication.** For this static bearer credential, `auth` holds two members, `"type": "static_bearer"` and the `mcp_server_url`. The token is absent, since responses never return a vault credential's sensitive fields. The inner `type` describes the kind of authentication and is separate from the outer `type`.

**Time.** Both `created_at` and `updated_at` are timestamps, in a form such as `"2026-03-15T10:00:00Z"`. The `archived_at` field is present with the value `null`.

**Labels.** The last two fields echo what the request sent: `display_name` is `"Example credential"` and `metadata` is `{"environment": "production"}`.